**Q: My Kotlin MCP client's answer ended with `[Stopped after 10 tool-use turns]`. Did the server crash?**

That line comes from the client's own turn cap and isn't a crash report. The Model Context Protocol (MCP) Kotlin tutorial client runs the tools that Claude requests, sends the results back, and repeats up to `MAX_TOOL_TURNS` times. The message means that Claude was still requesting tools when the cap ran out, and those last requested tools were not run. The client appends it with this line, where `wantsTools` is true if the final response contained a tool request:

```kotlin
if (wantsTools) finalText.add("[Stopped after $MAX_TOOL_TURNS tool-use turns]")
```

There are two fixes: raise `MAX_TOOL_TURNS`, or narrow your query.